**I'm reading up on Agent Skills and saw "ZDR" mentioned. If I upload a custom Skill and run it through the Claude API, how is that data retained?**

ZDR stands for Zero Data Retention, and ZDR arrangements do not cover Agent Skills. Two kinds of data are involved: Skill definitions, which for a custom Skill means the folder of instructions, scripts and resources you upload, and execution data from running Skills. Anthropic retains both according to its standard data retention policy.

An organization that has a ZDR arrangement should therefore expect the standard policy to govern its Skills usage. ZDR eligibility is listed feature by feature on Anthropic's "API and data retention" page, and Agent Skills are marked not eligible.